Live text from a Zoom meeting can be produced by Zoom itself or by an outside speech-to-text service such as Whisper or Deepgram. In the first case an app receives Zoom's built-in transcript over RTMS (real-time media access). In the second it receives RTMS audio and forwards that audio to the external service. These two choices make up the "Real-Time Transcription Pipeline" task in the AI Integration guide of the Zoom plugin for Claude, kept in anthropics/knowledge-work-plugins.